The consistency check on the Access Transparency transparency log (beta, read through the Compliance API) asks the log to prove that it extends a checkpoint, a signed commitment to its entries, that it issued for your organization earlier. When the log can no longer supply that proof for a checkpoint it once signed, record a verification failure. Do not handle the outcome as a usage error.